**To spot replies in a Zoom meeting chat thread, is it enough to check that the thread ID pointer isn't null?**

The Windows chat example in the Zoom plugin for Claude (anthropics/knowledge-work-plugins) uses a stricter test. It calls `GetThreadID()` on the Zoom Meeting SDK message object, an `IChatMsgInfo*` named `chatMsg`, and counts the message as a threaded reply only when two conditions hold: the returned ID is non-null, and it is not an empty string. The length check uses `wcslen`:

```cpp
const zchar_t* threadId = chatMsg->GetThreadID();
if (threadId && wcslen(threadId) > 0) {
    std::wcout << L"  Thread ID: " << threadId << std::endl;
}
```

This code runs inside `onChatMsgNotification`, the callback for newly arrived chat messages.